**Design note: append-only history with turn-scoped system messages**

*Goal.* A Python agent harness on the Claude Messages API needs short-lived instructions, such as a length limit for one reply, while keeping its conversation cacheable.

*Tension.* An ordinary mid-conversation system message reaches the model on every later request. Deleting it afterward changes history that was already sent.

*Choice.* Use turn-scoped system messages and only ever append. The feature is in beta, supported wherever other mid-conversation system messages are supported (same models, same platforms), and the Python SDK enables it through `betas` on the beta client:

```python
response = client.beta.messages.create(
    model="claude-opus-5-6",
    max_tokens=4096,
    messages=[
        {
            "role": "user",
            "content": "Draft a short status update on the database migration for the team channel.",
        },
        {
            "role": "system",
            "clear_at": "next_user_message",
            "content": "The reader is on call: keep this reply under 50 words.",
        },
    ],
    betas=["mid-conversation-system-clear-at-2026-08-21"],
)
```

*How expiry works.* With `clear_at` set to `"next_user_message"`, the text is delivered only while no `role: "user"` message comes later in the array. A message made up solely of `tool_result` blocks ends delivery too, so each client-side tool round expires the instruction. The harness appends a fresh copy when it wants the model to see it again.

*What the harness gains.* Earlier copies are never touched. With prompt caching enabled, the cache keeps matching because prior messages are identical from request to request. On models with preserved thinking, thinking blocks produced after an earlier copy stay valid for the same reason. No deduplication logic is needed, since the model sees only copies that follow the last user message.